A scheduler at a job shop has received suggestions before that said only "run it on the other cell", leaving her to redo all the analysis. She wants to know what a suggestion from her morning report has to include.

In Anthropic's Claude for Manufacturing plugin, the `daily-production-report` skill requires four parts in every reschedule proposal. The first is the move, with the changeover it implies. The second is what the move displaces: every job it pushes and where each lands. The third is what still misses, meaning the commitments not met after the move. The fourth is an explicit statement of what was checked and what was not.

The skill's file `reschedule-scope.md` says a proposal missing any of the four "is not actionable and should not be offered."